**Decision guide: users say Claude Opus 5.6 feels slow**

Claude Opus 5.6 (`claude-opus-5-6`) launched on December 21, 2026, built for long-running agentic coding and knowledge work, at $4 USD per MTok (million tokens) of input and $20 USD per MTok of output. A complaint about waiting can have two causes, and each has its own remedy.

**The screen shows nothing while the model reasons.** On Claude Opus 5.6, and on Claude Sonnet 5.6, thinking summaries arrive only after the reasoning ends. An app that displayed them live needs a different progress indicator. Thinking titles suit this case. Anthropic launched them in beta the same day on Claude 4 and later models: short status lines about what Claude is working on, returned instead of the summary. Use a streaming request, send the `thinking-display-titles-2026-12-01` beta header, and set this field:

```json
{"thinking": {"display": "titles"}}
```

**Output itself needs to come faster.** Fast mode gives quicker output at premium pricing. On December 21, 2026, it launched for Claude Opus 5.6 on Claude Models on Google Cloud (Anthropic managed) and on Claude Models on Google Cloud (Google managed). One field turns it on:

```json
{"speed": "fast"}
```

On the Google managed offering, the field belongs on a Messages API request, and Google Cloud sets the prices.

**Before either change reaches production,** confirm that the organization can run the model. Claude Opus 5.6 requires 30-day data retention unless the organization is eligible for zero data retention (ZDR) with it. Teams on ZDR or on a cloud platform such as Google Cloud should check that they meet the requirement.